Under programmatic tool calling (PTC), the Claude API pattern where Claude writes a script that invokes tools as functions, tool results are handled by ordinary control flow. The script can loop over results, filter them and branch on them inside the code execution container. Claude receives only what the script finally outputs. Token cost therefore scales with that final output and not with the intermediate results the script processed.